**Q: Is Claude's programmatic tool calling covered by zero data retention?**

No. Programmatic tool calling is not eligible for zero data retention (ZDR). The reason lies in how the feature is built: Claude writes code that calls your tools, and that code runs in a code execution container. Data in those containers is retained for up to 30 days. The feature keeps intermediate tool results out of Claude's context window, but that is a matter of token use and doesn't change its retention status. The container comes from the code execution tool, which programmatic tool calling requires at version `code_execution_20260120` or later.